Portfolio-rebalance-review, a skill in Anthropic's Claude for Financial Advisors plugin, saves nothing and runs no portfolio analytics without the advisor's agreement. A plain no has that effect, and so does a reply that answers the message's other questions while passing over the save, since asking again would be a second request. The skill has Claude continue with everything that needs no saved portfolio: the drift analysis, the model reads and mapping, the plan and the memo. Step 4b, which saves a proposed book, is not offered, and neither are the further reads.